A new teammate learns the standard for a job from material like a style guide, a clause library, samples of good output and earlier work that sets the bar. Claude in Claude Cowork learns the standard from the same material when it is included in a skill, a reusable folder that teaches Claude to do one kind of work. Files that play this role in a skill are known as references.